API requests that were blocked for hitting rate limits can be reviewed afterward in the Claude Console. A Developer, Billing, or Admin user who wants to look at those blocked requests goes to platform.claude.com/usage, the same report that breaks down token usage by model and API key. There, on the Usage page, the feature is called Rate-Limited Requests.